An operations engineer at a print shop has runbooks full of terminal commands that add a file to a Claude session. Each one includes a flag stating the kind of resource, and the engineer asks whether the runbooks need editing before the team installs the new command-line tool.

No edits are required. In version 2 of the `ant` CLI, which uses Claude API version `2026-10-21`, `--type` is optional on the beta command `ant beta:sessions:resources add`. The only value that `--type` can take on that command is `file`, so v2 sends it on your behalf when the flag is left off. Commands that continue to pass `--type file` work as before. New runbooks written for v2 can omit the flag, and old ones can keep it.